A health reporter is drafting a story about why people in one country die younger than their neighbours, and she wants to put questions about causes of death to Claude instead of hunting for figures herself. The IHME GBD connector, listed in the Claude marketplace at claude.com/marketplace/plugins/ihme-gbd, is made for this. It lets a person ask Claude about the Global Burden of Disease (GBD) study from the Institute for Health Metrics and Evaluation (IHME). Its subject is causes of death, disease burden and risk factors worldwide, and questions can concern any country, region, cause or risk factor. The listing has an "Add to Claude" button. After adding the connector, the reporter can ask about the country in her story and about the region around it.